A summary whose claims link back to supporting passages needs just one user message with two content blocks: the document first, the instruction second. The document block sets `"citations": {"enabled": True}` next to its `source`, `title` and `context`. In the Claude API's Python SDK, that message is sent with `client.messages.create`, here to `claude-opus-5-6`, with `file_id` holding the `id` of a Files API upload.

```python
import anthropic

client = anthropic.Anthropic()

document = {
    "type": "document",
    "source": {"type": "file", "file_id": file_id},
    "title": "Quarterly Plan",
    "context": "Draft shared with the team",
    "citations": {"enabled": True},
}
question = {"type": "text", "text": "Summarize this document."}

cited_response = client.messages.create(
    model="claude-opus-5-6",
    max_tokens=1024,
    messages=[{"role": "user", "content": [document, question]}],
)
print(cited_response)
```